**Q: I've covered multi-segment companies for years. When a quarter is reported, which lines does the model-update skill in anthropics/financial-services compare against my numbers, and does it go below the consolidated level?**

After an earnings release, the skill has Claude enter reported actuals into a table with the columns Line Item, Prior Estimate, Actual, Delta and Notes. Five rows are fixed: Revenue, Gross Margin, Operating Expenses, EBITDA (earnings before interest, taxes, depreciation and amortization) and EPS (earnings per share). Two more are placeholders, `[Key metric 1]` and `[Key metric 2]`.

It does go deeper where segment detail applies. In that case the model-update skill calls for updating each segment's revenue and margin and noting any shifts in segment mix.